`MissingRequiredClientCapabilityError` (code -32021) has a required `data` member inside its `error` object in Model Context Protocol (MCP) specification version 2026-07-28. The shape of `data` is `{ requiredCapabilities: ClientCapabilities }`, which names the client capabilities that the server needs for the request. This response reports that the `elicitation` capability is required:

```json
{
  "jsonrpc": "2.0",
  "id": 1,
  "error": {
    "code": -32021,
    "message": "Server requires the elicitation capability for this request",
    "data": {
      "requiredCapabilities": {
        "elicitation": {}
      }
    }
  }
}
```